Legacy ZDR is the name attached to the only exception in the zero data retention (ZDR) rule for Claude Managed Agents, a beta feature. Self-hosted Managed Agents under Legacy ZDR are the exception, and Managed Agents is otherwise not eligible for ZDR. Sessions in Managed Agents are stateful resources, so a session's transcript persists until the developer deletes it. A deployment that uses Anthropic-managed cloud sandboxes falls outside the exception, since the exception covers self-hosted Managed Agents only.